After the holidays, the owner of a small candle shop faces a cluttered catalog: an expired promo code, a gift set no longer sold, and a seasonal scent that was offered as a single purchase. She asks which of these she can put away through the Subbly plugin in the Claude marketplace.

The plugin for Subbly, an ecommerce platform, includes archive tools for ten kinds of record: bundles, bundle plans, collections, coupons, inventory items, one-time products, orders, plans, subscription products and variants. Each tool's name states what it archives:

```
archive_bundle
archive_bundle_plan
archive_collection
archive_coupon
archive_inventory_item
archive_one_time_product
archive_order
archive_plan
archive_subscription_product
archive_variant
```

For her cleanup, the promo code corresponds to `archive_coupon`, the gift set to `archive_bundle`, and the single-purchase scent to `archive_one_time_product`. Had the scent been sold on a recurring basis, the matching name would be `archive_subscription_product`.